**Why a blanket `OfContainers` rename goes too far in Go**

A project-wide replacement of `OfContainers` with `OfContainer` changes more than the latest Claude Go SDK version calls for. The latest version drops that trailing `s` in the beta unions and nowhere else, so limit the edit to those. On older v2 versions even the beta unions use the longer spelling, and an `unknown field` error from Go is the cue to try the other form. The union to leave untouched in this rename is `MessageCreateParamsContainerUnion`, where the field remains `OfContainers`.